**User profile permissions on Claude Platform on AWS**

*What IAM actions cover `/v1/user_profiles`? Does the enrollment URL call come with create or update?*

The enrollment URL call comes with neither. On Claude Platform on AWS, `POST /v1/user_profiles/{id}/enrollment_url` needs a dedicated action, `CreateUserProfileEnrollmentUrl`. The other user profile routes map as follows, with every action prefixed by `aws-external-anthropic`:

| Route | IAM action |
| --- | --- |
| `POST /v1/user_profiles` | `CreateUserProfile` |
| `GET /v1/user_profiles` | `ListUserProfiles` |
| `GET /v1/user_profiles/{id}` | `GetUserProfile` |
| `POST /v1/user_profiles/{id}` | `UpdateUserProfile` |
| `DELETE /v1/user_profiles/{id}` | `DeleteUserProfile` |

A `POST` to the collection creates a profile, while a `POST` to an ID updates one. CloudTrail classifies all six actions as Data events, meaning data-plane operations.